**Our raw-HTTP helper takes one "secret" argument. Can callers pass either an API key or an OAuth token to it?**

Only if the helper knows which kind it received, because the Claude API expects the two credentials in different headers. An API key travels in `x-api-key:`. An OAuth token, such as the one that the Anthropic CLI (`ant`) prints for your login, travels in `Authorization: Bearer`.

```sh
# API key
-H "x-api-key: $ANTHROPIC_API_KEY"

# OAuth token
-H "Authorization: Bearer $(ant auth print-credentials --access-token)"
```

A helper that hard-codes `x-api-key:` therefore needs a code change before it can carry an OAuth token. The same holds for any raw curl or httpx script: moving it to OAuth means changing the header, not just replacing the secret's value.